AWS credentials are what authenticate the documented curl request that sends events to a Claude Managed Agents session on Amazon Bedrock (the beta Send Events endpoint). The access key ID, secret access key and session token come from environment variables, and the request is signed for the `bedrock` service in `$AWS_REGION`. The signing scheme is AWS Signature Version 4, switched on with `--aws-sigv4`:

```bash
curl https://bedrock.$AWS_REGION.amazonaws.com/anthropic/v1/sessions/$SESSION_ID/events \
    -H 'Content-Type: application/json' \
    -H 'anthropic-version: 2026-10-21' \
    -H 'anthropic-beta: managed-agents-2026-04-01' \
    --aws-sigv4 "aws:amz:$AWS_REGION:bedrock" \
    --user "$AWS_ACCESS_KEY_ID:$AWS_SECRET_ACCESS_KEY" \
    -H "x-amz-security-token: $AWS_SESSION_TOKEN" \
    -d '{"events": [{"type": "user.message", "content": [{"type": "text", "text": "Summarize claim 2291."}]}]}'
```